# Decision guide: which Notes from the Field post to read

A team that is putting Claude into production can look to Notes from the Field for steps to follow. Anthropic publishes the series within Claude Resources on claude.com, and the best practices in it come from the company's forward deployed engineers, who take them from real customer deployments. Every post turns what those engineers learned while getting Claude into production into steps for another team to use. The choice of post depends on the question the team is asking.

**How does an agent idea reach production?** Read "How Anthropic's engineers turn ideas into AI agents," which the collection labels "Start here." Its subject is the process the engineers use in large enterprises, running from use case intake through design, evals and sign-off to production.

**Should an agent have fewer subagents?** The article dated Oct 22, 2026, "Building agents: When to fold subagents into your main agent loop," addresses this for agents built in Claude Platform. According to Anthropic, using fewer subagents in favor of progressively disclosed context and tools can raise quality and lower cost and latency, and the article explains when and how to migrate.

**What makes up an agent that runs indefinitely?** Such an agent is called an always-on agent, and it decides how and when to act across many sessions. "Building always-on agents" (Nov 13, 2026, Claude Platform) goes through the core primitives and shows how they fit together.

**How should a code modernization effort be organized?** For critical systems and regulated enterprises, the relevant article is "How to prepare for AI-driven code modernization projects," dated Sep 23, 2026 and labeled Claude Code.